Watching a lead agent and its helpers plan conference travel, an event organizer's developer sees only that a helper started and has not finished. He wants the details of that helper's work and a way to stop it alone.

What he is watching is the primary thread of a Claude Managed Agents multi-agent session. It is the session-level stream, a condensed view that shows the start and end of subagents along with blocking events. Each subagent works in its own session thread, so he lists the session's threads, finds the one in question, and streams it directly:

```
/v1/sessions/:id/threads/:tid/stream
```

To interrupt that particular thread, he sends a `user.interrupt` event together with its `session_thread_id`.